"Project sharing is turned off by your administrator" is the message shown in a Claude project's "Share" menu when sharing is off for you. Owners can turn off project sharing for a Team or Enterprise organization, and on Enterprise plans they can also do so for specific roles. While it's off, you can't add new users or groups, but you can still change or remove existing access. Classic projects that are already shared stay shared, and users with access keep it, except those who relied only on a project being public when sharing is disabled organization-wide.